**Q: Before enabling the TRES Finance plugin, I need to generate an API token and paste it in somewhere, don't I?**

No API token is required. When the MCP connector bundled with the TRES Finance plugin for Claude Code is first enabled, a browser window opens so you can log in to your TRES Finance account. Authentication is handled automatically via OAuth.

That connector is the TRES Finance MCP server, which the plugin uses to query and change TRES data. Data you exchange with it is handled under the TRES Finance privacy policy, published at https://tres.finance/privacy-policy/.